**Q: Splitting my long MCP tool into `create` and `get` is perfectly safe, right? The model just passes the job name back.**

That assumption failed for at least one team. SEP-1686, the Model Context Protocol Tasks proposal created 2025-10-20, reported that a team working on code migration tools had to debug a model that hallucinated job names when it had not listed them first. The proposal did not name the model.

Here `create` starts a job and `get` checks on it, so the model has to carry the job's identity between calls. The proposal called validating this across a large toolset time-consuming and error-prone. SEP-1686 is a historical record of the experimental tasks feature in the `2025-11-25` specification, not the current requirements.